**HTTP `402` `linked_organization_billing_unavailable` without streaming**

On a request that isn't streamed, `linked_organization_billing_unavailable` arrives from the Claude API as an HTTP `402` whichever way it arose. In Claude Platform OAuth linked billing (beta), which charges requests to a customer's linked organization, Anthropic may have been unable to bill the organization before the reply started, for example because of a suspension, and the response gives no reason. Or a reply in progress was cut. Cover both cases: have the customer check their Claude account and billing status with Anthropic, and buy credits at platform.claude.com/spending/billing.